**The Summary tab is stuck on my format check, which always passes. I assumed metric order in `_state.json` was cosmetic?**

Order decides the headline. In the eval report for a Claude app built through `/claude-api build-eval`, the headline metric is the first entry under `metrics` in `_state.json` that has `kind: "binary"`. If no entry is binary, the first entry of the list is used.

Four things track that headline: the Summary tab, the lite report, the trajectory file and `--verify`. List the metric you care about most first, ahead of a constant format check. Note the precedence too: a binary format check will still be picked over a non-binary metric listed above it, because the first binary entry wins.